"Did I miss a container?" asks a developer deploying a connection between Claude and a car-wash franchise's private membership MCP (Model Context Protocol) server. The running container is called `mcp-proxy`, yet the settings she edited all mention a gateway, and no gateway container exists.

Nothing is missing. In MCP tunnels on Claude Platform (research preview, access by request), both names belong to the proxy, Anthropic's component that routes requests to MCP servers in the private network. Which name appears depends on where she looks:

- `mcp-proxy` is the image name, the Compose service name and the Helm container name.
- `mcp-gateway` appears in the config path inside the container, `/etc/mcp-gateway/config.yaml`, and corresponds to the Helm values prefix `gateway.config.*`.

She should look for `mcp-proxy` when finding the image, service or container, and edit values under `gateway.config.*` when configuring that same proxy through Helm.